A developer at a fitness-coaching company has prepared a Google Cloud project and is hunting through the Claude Console for the place to link a bucket for her workspaces' safety data.

The feature is customer-owned storage in Enterprise Frontier Safeguards (EFS, in beta), which keeps Sealed Safety Data in a bucket in the customer's cloud account. An Organization Admin connects it as follows:

1. Work from the Anthropic organization whose workspaces will use the bucket.
2. Open the Data retention page at `https://platform.claude.com/data-controls/retention`.
3. Select **Organization** at the top.
4. Click **Connect storage**.
5. On Claude Platform, select **Google Cloud Storage**.

On Claude Models on Google Cloud (Anthropic managed), the dialog asks for no provider. If **Connect storage** is missing or unavailable, or **Google Cloud Storage** shows **Not available yet**, the next step is to contact the Anthropic account team.